**Q: Finance wants cost numbers and my manager wants adoption numbers for Claude. Does analytics chat cover both?**

It does. Analytics chat is available on the Enterprise plan to people with analytics dashboard access, and it answers plain-language questions in both areas.

For adoption, ask "Show me daily, weekly, and monthly active users," "How did our key metrics change week over week?" or "Is our stickiness going up or down?"

For spend, ask "Show me daily spend for the last 30 days," "Break down spend by model," "Compare spend on Claude vs Claude Code," or "What's our cost per active user?" A projection is available too: "What will we spend this month at the current rate?"